Some Slack channels and workspaces have Bundle attachments that a Claude Tag API pipeline can't modify, and one kind of Bundle can't be attached or detached by API at all. Both restrictions come from an on-call setup: they cover the places that it manages and the Bundle (named set of access) that belongs to it. Leave these out of automated attach and detach jobs. The Claude Tag API is a beta limited to Claude Enterprise organizations.